**Can I dedupe on `status == previous_status`?**

*To cut noise I discard attestation activities where the two statuses match. Those are only harmless re-saves, right?*

No, that filter also throws away lapses. On Security posture attestation activities in the Compliance API's Activity Feed, `status` equals `previous_status` for both `renewed` (saved again with the same value) and `lapsed` (ended automatically). On `lapsed`, the value is the one that ended, and it can be `completed`, `accepted_risk`, or `control_failed`.

Think twice about discarding `renewed` as well. When someone saves the same value after a `lapsed` activity, the feed records `renewed` and not `attested`, so that activity is your record of the save after the lapse. Branch on `action` instead of comparing the two statuses.